**Q: My service authenticates to the Claude API fine at startup, then gets a 401 the first time it refreshes. The token file on disk hasn't changed, so why would it stop working?**

The unchanged file may be the cause. In Workload Identity Federation, the assertion is the JWT that your identity provider issues, and an assertion carrying a `jti` claim can be exchanged only once. A refresh that rereads an unrotated token sends the same JWT again and fails on that second exchange. Retry loops that resend a JWT fail the same way.

The response says only `Authentication failed`, so confirm the diagnosis in the Claude Console's authentication history, where replayed attempts carry the reason `jti_reused`. Fix it by minting a fresh assertion for each exchange.